**Q: I want to try embedding-based tool search with Claude. What does the library of tools I search over actually look like?**

It is an ordinary Python list. In the Claude Cookbook recipe "Tool search with embeddings" (published November 24, 2025), the demo `TOOL_LIBRARY` holds 8 tool definitions across two domains, Weather and Finance. Each entry is a JSON-style object with a `name`, a `description` and an `input_schema`. That schema has type `"object"` and contains `properties` (the parameters) plus a `required` list:

```python
TOOL_LIBRARY = [
    {
        "name": "get_timezone",
        "description": "Get the current timezone and time for a location",
        "input_schema": {
            "type": "object",
            "properties": {
                "location": {
                    "type": "string",
                    "description": "City name or timezone identifier",
                }
            },
            "required": ["location"],
        },
    },
    # ...7 more tools
]
```

Eight tools keep the demonstration clear. The same approach scales to hundreds or thousands.